**`try_next()` failed mid-turn. Recovery steps?**

*Rust, Claude Managed Agents session events. Connection dropped. What now?*

Reconnect to the same session in three steps. The methods are beta and live under `client.beta()`.

First, open the stream again:

```rust
let events = client.beta().sessions().events();
let mut stream = events.stream(&session.id).await?;
```

Second, read the session's event history with `events.list(&session.id).auto_pager()`. You need it because a stream delivers only events that come after it was opened, so whatever happened during the gap is missing from the new one.

Third, skip every event ID you have already handled. The history includes events you processed before the drop, so keep a set of handled IDs and check each event against it. Use the same steps when the stream ends without an error, since that can also happen before the turn is over.